If every Claude API request in a long conversation is billed at the regular input token price for the whole history, prompt caching may never have been enabled. The API caches nothing unless the request asks for it. Asking means either placing an explicit breakpoint or switching on automatic caching at the top level of the request, and both use the `cache_control` field. For automatic caching in the Python SDK, the argument is `cache_control={"type": "ephemeral"}`.